# How to show and remove a remote user's video with the Zoom Video SDK Canvas API on Windows

These steps follow `SubscribeToUser()` and `UnsubscribeFromUser()` in `VideoCanvasManager`, the C++ class in the Zoom plugin's Windows video-rendering example. The class keeps two maps keyed by user: `m_userWindows` for window handles and `m_userCanvases` for canvases, the objects through which the SDK renders into a window.

1. **Reject users who should not be subscribed.** Return if the pointer is null, if `m_userWindows` already holds the user, or if the user's video is off:

```cpp
IZoomVideoSDKRawDataPipe* pipe = user->GetVideoPipe();
if (!pipe || !pipe->getVideoStatus().isOn) {
    return;
}
```

2. **Create a window and subscribe.** Record the new handle in `m_userWindows`, fetch the canvas, and bind it to the window:

```cpp
IZoomVideoSDKCanvas* canvas = user->GetVideoCanvas();
if (canvas) {
    ZoomVideoSDKErrors err = canvas->subscribeWithView(
        hwnd,
        ZoomVideoSDKVideoAspect_PanAndScan,
        ZoomVideoSDKResolution_Auto
    );
```

3. **Act on the result.** Compare `err` with `ZoomVideoSDKErrors_Success`. Add the canvas to `m_userCanvases` only on success. Otherwise log the error, destroy the window just made, and erase the user from `m_userWindows`.

4. **Remove the video when it is no longer needed.** Look the user up in `m_userWindows` and do nothing if no window is found. If one exists, call `canvas->unSubscribeWithView(hwnd)` with the same handle used to subscribe, and destroy the window only after that call. The user is dropped from both maps, and `UpdateLayout()` then rearranges the remaining videos.